In code review at a used-instrument marketplace, a developer proposes silencing one class of 400 errors in the appraisal chat forever, so that sellers never see a failure. The errors come from Claude Fable 5.2's prefix check, which rejects `thinking` blocks sent back after the `system` prompt, `tools` or earlier messages were edited.

The setting in question is `prefix_mismatch_behavior`. Its default, `"error"`, is the right production choice when a mismatch can only mean a bug in the app's code. The other value, `"drop_block"`, needs the `thinking-binding-controls-2026-08-01` beta header. It discards the affected blocks and lets the request continue without that reasoning.

The reviewer should accept `"drop_block"` only as a stopgap while someone fixes the offending edit. It isn't meant for long-term use, since dropping blocks can raise output tokens.